The `spellcheck` object in Claude Code user or managed settings, which underlines misspelled words in the prompt input, has four fields:

- `enabled`: a Boolean.
- `checker`: `"aspell"`, `"hunspell"`, `"ispell"` or `"auto"`. The default, `"auto"`, takes the first of the three found on `PATH`.
- `language`: a string passed to the checker as its dictionary name. It defaults to the checker's own dictionary.
- `color`: a terminal color name, `#rrggbb`, `rgb(r,g,b)`, `ansi256(n)` or `ansi:<name>`. It defaults to the theme's error color.

```json
{
  "spellcheck": { "enabled": true, "checker": "hunspell", "language": "en_GB" }
}
```